# Four levels of usage data, from thread to organization

Claude Managed Agents (beta, header `managed-agents-2026-04-01`) reports consumption at several levels. This example moves outward from a single thread, using illustrative numbers.

**Level 1: the thread.** A multiagent session has several threads, and each has a `usage` object of its own with `list_cost` and `active_seconds`. Java and PHP spell these `listCost` and `activeSeconds`; C# and Go use `Usage`, `ListCost` and `ActiveSeconds`. Suppose two threads report 95 and 60 cents.

**Level 2: the session.** The session object reports, in part:

```json
{
  "usage": {
    "list_cost": { "amount": "187", "currency": "USD" },
    "active_seconds": 342.5
  }
}
```

The amount is cents at public list rates, so this is $1.87, while the threads add up to $1.55. A gap is expected. Thread figures exclude the cost of the session's running time, and each is rounded independently. When the two disagree, the session's `list_cost` is authoritative.

**Level 3: the agent.** To compare agents, group by `agent_id` in the Usage and Cost Analytics API. Grouping by `session_id` in that API gives a session-by-session view instead. In the Claude Console, token usage per agent appears on the Usage page when **Group by** is set to **Agent**.

**Level 4: the organization.** Session usage is part of the organization-wide totals on two Console pages:

* Usage: `platform.claude.com/spending/api-usage`
* Cost: `platform.claude.com/spending/cost`